An online bookshop runs a PHP shopping assistant on Claude. For a single trial conversation, a developer wants different instructions, and his plan is to clone the whole assistant definition and throw the copy away afterward.

Claude Managed Agents (beta) makes the clone unnecessary. The settings `model`, `system` and `tools` are set on the agent object, the persistent definition created in PHP with `$client->beta->agents->create()`. A session, which is one run of that agent, can override them by using the `agent_with_overrides` form of its `agent` parameter.

The override applies to that session only. The trial conversation gets its altered system prompt, while other sessions that reference the same agent keep its own settings. An existing agent is still required, so the developer starts from the shop's stored agent when calling `$client->beta->sessions->create`.